An analyst at a wholesale distributor has been asked to turn an inventory spreadsheet into a table inside the company's ASP.NET Core web app. The app already uses DevExtreme. He has to decide which fields appear across the top and hook the table up to the stock records.

For this job, DevExpress's Dx Devextreme plugin for Claude offers the devextreme-datagrid skill. It helps developers use the DevExtreme DataGrid component, called dxDataGrid, and is meant for questions on topics such as DataGrid configuration, columns and data binding. Columns cover the fields he wants shown, and data binding covers connecting the grid to the inventory data. The skill works across Angular, React, Vue, jQuery and ASP.NET Core Controls.